# Briefing: the missing statement in math-proof's siege skill

**What it is.** In `/math-proof:siege`, the multi-agent skill of the math-proof plugin for Claude Code, the missing statement is the single unproved claim that, together with results already PROVED in the ledger, yields the goal or its negation. From round ESC_ROUND on, unless a complete proof or refutation is in hand, the judge rewrites a summary section called 'The chain and the missing statement' every round, in four parts: Chain, Missing statement, Why it should hold, Tried so far. Where no reduction to one statement exists yet, the strongest intermediate claim needed next takes the role, and the chain says what would remain.

**How it is worded.** Every quantifier, every definition and every hypothesis of the problem that it may use is written out. A statement that loses a hypothesis it needs becomes false, and refuting it would discredit a sound line of attack. Restrictions of its own are allowed only when PROVED entries settle everything outside them. Without that, it is a special case and not the missing statement.

**How it is tracked.** It enters the ledger as an OPEN line with locator `roundN_plan` on first statement and on each rewording, and the replaced wording is RETRACTED. The judge supplies a sketch of at most fifteen lines explaining why it should hold. Each query already spent on it is listed with its locator, its approach and what it yielded.

**How progress is measured.** Over the last two rounds, four things count: proving the missing statement, proving the [GOAL] claim, a new PROVED result valid for every object the hypotheses admit that shortens the chain, or replacing the statement with a strictly simpler one. A merely narrower statement does not count.